**Claude Code v2.1.207 and untracked `.claude/settings.local.json` approvals**

Claude Code v2.1.207 marks a change in how approvals for Model Context Protocol (MCP) servers defined in `.mcp.json` are handled. Earlier versions applied approvals from an untracked `.claude/settings.local.json` even in a folder the user had never trusted. From v2.1.207, Claude Code waits for the workspace trust dialog in such a folder, unless the folder is the user's home directory or a directory whose `.claude` is set as `CLAUDE_CONFIG_DIR`.